The HIPAA configuration is what a Claude Enterprise organization's Primary Owner applies to bring local Claude Code and Claude Cowork under Anthropic's business associate agreement (BAA) on a HIPAA-ready plan. Anthropic states two properties of it. Its scope is the whole organization, and the Primary Owner can't remove it after applying it.